**A 24-hour cache that holds only the schema**

Up to 24 hours after its last use, a JSON schema sent to Claude for schema-shaped responses can still be in a cache. It is the only item cached; the prompt text and the output that Claude generates are not stored. Tools marked `strict: true` fall under this arrangement too, because strict tool use shares one grammar pipeline with the feature. These are the terms of the qualified zero data retention (ZDR) eligibility of Claude structured outputs, which comes with restrictions for Covered Models.